**Q: I skipped setup for the ip-legal plugin. I assume the setup interview is the only option the FTO triage will offer me?**

There is a second option. In Anthropic's claude-for-legal repository, the profile-loading step of the ip-legal `fto-triage` skill (freedom-to-operate triage) has Claude check the practice profile, `~/.claude/plugins/config/claude-for-legal/ip-legal/CLAUDE.md`. If the file still contains `[PLACEHOLDER]` or `[Your Company Name]`, Claude is told to say that the profile isn't configured and to offer two choices.

The first is to run `/ip-legal:cold-start-interview`, described as taking 2 minutes, which configures the profile so that posture, jurisdictions and approval chain fit your practice. The second is to say "provisional," which runs the triage against generic defaults and tags the output as provisional, so you can see what the skill does before committing.